**When a tunnel backup goes stale**

Each new certificate authority (CA) or token calls for a fresh encrypted backup of a Docker Compose install of a Claude Enterprise MCP tunnel. What gets backed up is sensitive: the connect token, the TLS key and the CA key, the last of which is absent only if you supply your own server certificate. The live copy needs file permissions and encryption at rest, and anyone who can use Docker should be counted as having root access. All of these secrets sit in the deployment's `data/` directory.